**`llm` graders and run-to-run variation**

An `llm` grader in Claude Code's `claude plugin eval` asks a judge model for a verdict on what Claude produced. Because a model supplies the answer, the verdict can differ between runs, and the variation grows with the length of the text the judge has to read. Keep `llm` graders for short outputs, and write each rubric as concrete PASS and FAIL conditions:

```markdown
---
type: llm
---

PASS if <what a correct response contains>.
FAIL if <what a wrong or missing response looks like>.
```